Effort, the Claude API setting for how thorough the model is, had a measurable effect on Opus 5.5's latency in the Claude Cookbook's eval of November 2, 2026. Compared with the default of medium, low effort cut median (p50) latency by a significant 13%, from 6.2s to 5.3s, with no significant change in 90th-percentile (p90) latency or accuracy. High effort raised p50 by 7% and p90 by 12%, both significant, and did not significantly change accuracy.